Lucia, a QA analyst, heard that a guardrail plugin for Claude can look through a conversation and pick out behaviors to prevent. Before she recommends it to her team, she wants to know which part of the plugin does that reading and what sets it off.

In Hookify, a Claude marketplace plugin, that part is an included agent called `conversation-analyzer`. Its job is analyzing conversation transcripts to find behaviors worth preventing with hooks. Hooks are steps that run at set points, such as before a tool call or when a prompt is submitted. One typical trigger for the agent is the `/hookify` command being invoked without arguments:

```
/hookify
```

That bare command is the one that auto-generates rules from behaviors the user has corrected, so Lucia can point her team to it.